The `.env.event` file in the `agent-battle` directory supplies two settings for Anthropic's Agent Battle workshop: the event server URL and the Minecraft world seed. The launcher script `setup.sh` reads the file automatically. If the host announces a new URL partway through the session, a participant has two ways to switch to it: pull the updated repository, or override the value with an environment variable.

```bash
git pull
# or
export EVENT_URL=...
```